**Upgrading six always-on runners**

Luis is the only infrastructure person at a small robotics startup. Six long-running replicas handle the team's Claude Code cloud sessions, they have sat on the same release for months, and he wants them on a newer one. This static set of replicas is a fixed fleet of runners in a Claude Code self-hosted environment, available in public beta on Team and Enterprise plans.

The upgrade has three steps:

1. Read the changelog entries between the current version and the one being installed.
2. Install the newer version, or rebuild the image.
3. Restart the runners.

The restart matters because sessions run the runner's own binary by default, and a host-level update takes effect only the next time the runner starts. These steps are for a fixed fleet; on-demand runners that are already up must not be restarted.